**Asking Claude Cowork for themes, quotes and open questions**

Suppose the goal is a findings doc with five to seven themes under plain names, two or three word-for-word quotes per theme labeled by participant ID, and the team's unanswered questions at the end. With the transcript folder selected in Claude Cowork's chat bar, this recommended prompt requests exactly that:

```
Synthesize the interview transcripts into a research findings doc. Cluster the observations into 5-7 themes, name each plainly, support each with 2-3 verbatim quotes attributed to participant ID, and end with the open questions the team still needs to answer.
```